**Briefing: the status of Claude Managed Agents as recorded in cma-primitives.md**

*The document.* Anthropic's GitHub repository `anthropics/launch-your-agent` contains a file named `cma-primitives.md`, an inventory of the features and primitives of Claude Managed Agents (CMA). It calls itself the design substrate for the "launch your agent in ~60 min" skill. Its contents come from a full read of the Managed Agents docs on 2026-06-14, refreshed on 2026-09-21 against the live docs and the public release notes. Should the file drift, it says that the live public docs win.

*The product.* CMA is described there as a hosted agent harness. A developer supplies the definition of an agent (model, prompt, tools), while the agent loop, the execution of tools and a sandboxed Linux container run server-side at Anthropic. It targets long-running, asynchronous, stateful work. The Messages API is the alternative, and with it the developer writes the loop.

*Availability.* The product is in beta and is enabled by default for all API accounts. Requests carry the header `anthropic-beta: managed-agents-2026-04-01`, which the SDK adds automatically. One exception applies: on the `/v1/memory_stores…` endpoints, the docs now send `agent-memory-2026-07-22` in place of that value. A call that sends both gets a 400.

*Limits.* Because it is stateful by design, CMA is not eligible for Zero Data Retention or for a HIPAA BAA. Sessions and files can still be deleted at any time.

*Getting started.* Inside Claude Code, the command `/claude-api managed-agents-onboard` provides a guided setup.